"We cache about 70% of our prompt, mostly examples that drive good outcomes for our users." That figure refers to prompt caching, which stores part of a prompt for reuse, and the speaker counted it as a key differentiator for Claude. He put Claude's large context window alongside it, crediting the larger window with nuanced, cost-effective steering of responses. The speaker was Mike Chu, engineering lead at Cove, a visual AI workspace that used Claude 3.5 Sonnet and Claude 3 Haiku.